**Getting schema-shaped data from Claude in Ruby**

When a Ruby application needs to pull fields out of Claude's reply, it helps to have the reply follow a fixed JSON schema. The Anthropic Ruby SDK lets you describe that shape, for instance as an `Anthropic::BaseModel` subclass, and attach it to the request so that the response is constrained to match. This capability is called structured outputs, and the parameter that carries the format is `output_config`.

```ruby
class FamousNumber < Anthropic::BaseModel
  required :value, Float
  optional :reason, String, doc: "why is this number mathematically significant?"
end

# anthropic is an Anthropic::Client
anthropic.messages.create(
  model: "claude-sonnet-5-6",
  max_tokens: 1024,
  messages: [{role: "user", content: "give me a famous number"}],
  output_config: {format: FamousNumber}
)
```